A heading such as "5 papers about o-series models" counts items without saying what they found. "Inference-time scaling beats more params for reasoning" states a claim. One Claude Managed Agents quickstart asks its agent for the second kind of label, so that posts from arXiv, Hacker News or a blog are grouped by theme regardless of where they appeared. This is the cluster-naming rule in the Field monitor prompt.